SEP-2484, a Model Context Protocol (MCP) proposal created 2026-03-27, sets the order of authority between the specification and its conformance tests. The tests are derived from the specification text and are subordinate to it. Where a conformance test and the MCP specification disagree, the specification is authoritative and the test is treated as a bug.